**Q: With automatic caching on the Claude API, what actually gets cached if I never point at anything?**

The last cacheable block in the request. Automatic prompt caching removes the step of annotating content blocks: you pass one top-level argument, `cache_control={"type": "ephemeral"}`, and the API applies caching to that final cacheable block. In the Python SDK, the argument sits beside `model` and `max_tokens`, not inside `system` or `messages`:

```python
import anthropic

client = anthropic.Anthropic()
response = client.messages.create(
    model="claude-opus-5-6",
    max_tokens=16000,
    cache_control={"type": "ephemeral"},  # auto-caches the last cacheable block
    system="You are an expert on this large document...",
    messages=[{"role": "user", "content": "Summarize the key points"}],
)
```

This is the recommended mode. To choose a particular block yourself, put `cache_control` on that content block instead.